A camera-rental advisor carries its whole gear catalog in the system prompt. Its developer assumed that once the server held the conversation, caching would follow automatically, yet nothing is being cached.

Message threads (beta on the Claude Messages API) and prompt caching are separate. A thread alone makes later turns send only new messages; it caches nothing unless you add cache breakpoints yourself or set the optional top-level `cache_control`, which asks for prompt caching on each turn. With the Python SDK thread helper:

```python
thread = client.beta.messages.thread(
    model="claude-opus-5-6",
    max_tokens=1024,
    cache_control={"type": "ephemeral"},
    system=catalog_prompt,
)
thread.send({"role": "user", "content": "Which lens suits indoor sports?"})
```

Even with this field, nothing is cached until the full conversation, together with `system` and `tools`, reaches the minimum cacheable length.